Every attempt by a hotel group's developer to add a domain entry to a Claude Tag Bundle ends in `503`. Adding a plugin fails the same way, and a longer backoff has made no difference.

A `503` from the Claude Tag API is usually temporary, but this pattern matches a lasting cause. An organization that stores data outside the US gets a `503` whenever it adds a repository or plugin to a Bundle, and also whenever it adds or updates a credential or domain entry.

The developer should stop retrying and ask the Anthropic account team whether the organization stores data outside the US. This check applies when the failing request adds or updates something in a Bundle. The Claude Tag API is in beta (header `anthropic-beta: experimental-claude-tag-2026-10-21`) and is available only to Claude Enterprise organizations.